# Procedure: excluding Anthropic's IP ranges from a location or sign-in frequency policy

Claude's Microsoft 365 connector makes server-side requests from Anthropic's IP ranges. A Microsoft Entra Conditional Access policy that restricts sign-ins to your own network, or that enforces a sign-in frequency, blocks those requests for every member. Excluding the two Claude applications (M365 MCP Server for Claude and M365 MCP Client for Claude) isn't sufficient alone, so Anthropic recommends excluding its IP ranges too.

**Before you start**

- Confirm the policy type. Don't apply this exclusion to a device compliance policy, because it would switch off the device check for the connector. Members blocked by a device policy should reconnect from a device that satisfies it.
- Understand the reach. The policy stops applying to every request from Anthropic's addresses, which covers all connector activity for all members. With a sign-in frequency policy, a connection then stays signed in until it expires after 90 days of inactivity. Leave the policy unchanged if you want periodic reconnects.
- To see the effect first, clone the policy in report-only mode.

**Steps**

1. In the Microsoft Entra admin center, go to **Conditional Access > Named locations** and create an IP range location.
2. Enter every current IPv4 range, in full, from Anthropic's Outbound IP addresses list. Add new ranges here whenever Anthropic adds them to that list.
3. Leave **Mark as trusted location** unchecked so that other policies relying on trusted locations aren't affected.
4. Open the blocking policy and go to **Conditions > Locations > Exclude**.
5. Add the new named location, keeping any existing exclusions for the Claude applications.
6. Save, then wait a few minutes for the change to apply.
7. Ask an affected member to disconnect and reconnect Microsoft 365 in **Customize > Connectors**.